Each morning a ski resort's snow-report generator runs in two places. The developer tests it on his laptop, and a CI pipeline backed by the company's identity provider runs it on a schedule. He expected a single login method to serve both.

The Claude API matches the authentication method to where the code runs. On his own computer, he signs in with the CLI:

```bash
ant auth login
```

For the pipeline, the fit is Workload Identity Federation, the method meant for code in CI or on a server that has an identity provider.

If the generator makes direct HTTP requests, either route still works, because both CLI sign-in and Workload Identity Federation can yield an access token. That token is sent as `Authorization: Bearer <token>`. It doesn't go in the `x-api-key` header, which takes only a Developer API key.